An email that asks for product information and, further down, mentions a failed software installation contains two intents. A support router using a Claude model like `claude-haiku-5-5` might find it difficult to tell which one is the customer's main concern. Spelling out how the intents should be prioritized lets Claude better rank what it has extracted and pick out the primary one. This step is the solution to issue prioritization confusion, an expected edge case in ticket routing.